**Q: User profile IDs on the Claude API: can someone decode one and recover what I entered about the customer?**

There is nothing of that kind to decode. When you create a user profile for an end customer (a customer who uses Claude through your product or platform), Anthropic assigns the profile an opaque ID. That ID holds none of the details you provided about the customer. You send it with every request you make for that end customer, which lets Anthropic tell their traffic apart from your own usage and from your other end customers' traffic. You also don't need to share identifying information about end customers to create or use profiles in the first place.